# Briefing: installation and Linear tokens in the Claude Managed Agents bridge

**Subject.** The Linear × Claude Managed Agents bridge (anthropics/claude-quickstarts, `managed-agents/linear`) connects Linear issues to a Claude Managed Agent and keeps its Linear tokens in a local file, `.linear-tokens.json`.

**How a workspace becomes the owner.** With the server running under `bun run dev`, someone visits `/oauth/authorize` on the bridge's public URL and approves. The server logs `[oauth] installed in "<name>" (<org-id>)`, and from then on that Linear workspace owns the bridge. Adding the logged org ID to `LINEAR_ALLOWED_ORG_IDS` pins the ownership. The agent can then be @mentioned in an issue.

**Why a corrupt token file stops the server.** The bridge exits with `FATAL: … .linear-tokens.json is not valid` instead of treating a broken file as empty, because an empty reading would let any workspace install. Repair the JSON, or remove the file and go through `/oauth/authorize` again.

**OAuth errors and their meanings.**

| Signal | Meaning | Action |
|---|---|---|
| `Linear refused to refresh the token for org …` | Linear answered `invalid_grant`; the workspace uninstalled the app | Reinstall at `/oauth/authorize` |
| `invalid_client` in the log | `LINEAR_CLIENT_SECRET` is wrong | Correct the secret |
| "Linear rejected the install" after approving | Usually `BASE_URL` differs from the app's callback URL | Read Linear's response in the server log |

**Before production.** The bridge writes the token file owner-only (`0600`) and replaces it atomically. The quickstart's setup guide calls that "enough for a laptop and not for a server" and recommends a real secret store. It also advises swapping ngrok for a real deploy (Cloudflare Workers, Fly, etc.), moving the in-memory `seenEventIds` Set and the pending OAuth `state` map to Redis or a DB for multi-instance deploys, and subscribing the Anthropic endpoint only to the events handled.